**Pre-launch checklist for a computer use screenshot handler**

Run through these items before connecting a desktop environment to Claude's computer use toolset, `computer_toolset_20260801`. The handler is the application code that answers `screenshot` and `zoom` calls with images.

- [ ] **The display resolution suits the work.** Use 1024x768 or 1280x720 for general desktop tasks and 1280x800 or 1366x768 for web applications. Stay at or below 1920x1080 to prevent performance issues. If you go higher anyway, confirm that coordinates are scaled accurately.
- [ ] **Both kinds of image fit the model's size limits.** Zoom images count as well as screenshots. The Claude API does no downscaling, and it answers an oversized `tool_result` image with a validation error. The toolset has no display dimensions to set.
- [ ] **The encoding is base64 PNG or JPEG.** Consider compressing large captures to improve performance.
- [ ] **Useful metadata travels with the image,** such as a timestamp or the display state.
- [ ] **Retina is handled once.** macOS Retina displays capture at a device pixel ratio of 2, which gives an image with twice the resolution of the logical screen coordinates. Either shrink the capture by 2x before sending it or halve Claude's coordinates before clicking.
- [ ] **Resizing and clicking share one factor.** For the limits of models earlier than Claude Opus 4.7 (1,568 px / 1.15 MP), the Python calculation is:

```python
import math

scale = min(1.0, 1568 / max(width, height),
            math.sqrt(1_150_000 / (width * height)))
new_size = (int(width * scale), int(height * scale))
screen_x, screen_y = x / scale, y / scale  # apply before clicking
```

Models that support the toolset have higher limits (2,576 pixels on the long edge, 4,784 visual tokens), so size their images by visual tokens.